**Q: I figured Claude Tag adds our Google service-account credential from inside Claude's sandbox when it calls Drive. Is that where it happens?**

That isn't where it happens. For a Google connector that Claude Tag sets up with a GCP service-account key, the credential is injected by a component called the Agent Proxy. The Agent Proxy does this at the network boundary, which is outside the sandbox.

Your part is to supply the JSON key file from Google Cloud Console in the **GCP service account key (JSON)** field of the **Custom connector** form and to list the Google hosts under **Allowed websites**.